Since an upgrade to Claude Opus 5.6, a Python script that drafts podcast show notes sometimes can't find the answer in the first element of the response's content list. The developer had assumed the notes always sit at position zero.

A Messages API response holds an array of typed blocks, and the `text` block can come after a `thinking` block. Claude Opus 5.6 uses adaptive thinking that can't be turned off, so position is unreliable. Selecting by type works with either layout:

```python
import anthropic

message = anthropic.Anthropic().messages.create(
    model="claude-opus-5-6",
    max_tokens=1024,
    messages=[{"role": "user", "content": "Draft show notes for an episode on beekeeping."}],
)
print(next(block.text for block in message.content if block.type == "text"))
```

The expression skips any block that isn't `text` and returns the first one that is. Thinking tokens on this model also count toward `max_tokens`.